The brand-check skill in the Canva plugin for Claude runs brand-kit compliance checks on a Canva design. It audits the design across five dimensions: color palette, typography, logo treatment, copy tone and overall consistency. Issues are then flagged with one of three labels, which are on-brand, off-brand and unverifiable. The plugin's marketplace listing gives "Check this Canva design against my brand kit" as a prompt to try.